The `compaction` block from Claude API on-demand compaction (beta `compact-2026-09-04`) is a summary that replaces the messages it covers, so none of those messages should follow it in the history. The API may not flag the mistake: re-sent summarized messages can pass without an error. The model then reads the same material twice, first as summary and then verbatim. On a model with preserved thinking, which checks replayed thinking against the conversation before it, the thinking inside those messages and after them becomes invalid. Dropping them is the application's job.